**Traces and metrics on a self-hosted Claude Managed Agents server**

Traces and metrics are off by default in self-hosted Claude Managed Agents, where you operate the server yourself. The server records neither until you enable them through the standard OpenTelemetry environment variables. Once they are on, the only destinations are the ones that those variables point to. Metrics have one more route: a Prometheus endpoint can expose them. That endpoint is a separate listener, off unless you turn it on, with the default address `localhost:9464`.